`AnthropicApiKeySecretArn` is an output of the CDK stack in anthropics/riv2025-long-horizon-coding-agent-demo, an archived demo repository. It gives the ARN of the AWS Secrets Manager secret that stores the Anthropic API key. The value of that secret has to be set manually after deployment, which is the first post-deployment step in the infrastructure README. The ARN and the key replace the two placeholders in this command:

```bash
aws secretsmanager put-secret-value \
  --secret-id <AnthropicApiKeySecretArn> \
  --secret-string "your-api-key-here"
```